A legal-drama fan fiction site collects thumbs-up and thumbs-down votes on streamed story continuations and groups the votes by model. The developer records whichever model name her code put in the request. Since she enabled server-side fallback on the Claude API, where the server moves a request to another model, she suspects some votes are landing in the wrong column.

Her suspicion is reasonable. With server-side fallback, another model may take over during a streamed response, so the model she asked for is not necessarily the one that answered. An application streaming with server-side fallback can find out which model answered, and that is the value to store next to each vote. The example "Streaming a response with server-side fallback" covers finding the answering model, along with showing text as it streams and marking the takeover point.